**I've only ever made normal Messages API calls to Claude, one after another. When would I switch to batches, and what do people actually use them for?**

Pick Claude's Message Batches API when the volume is large, no one needs an immediate response, and cost efficiency matters. It processes groups of Messages requests asynchronously at half the standard price. Four kinds of work fit it well:

- Large-scale evaluations, such as running thousands of test cases.
- Content moderation across large volumes of user-generated content.
- Data analysis, producing insights or summaries for large datasets.
- Bulk content generation, for example product descriptions or article summaries.

If each request needs its answer right away, stay with synchronous Messages requests sent one at a time.